Most B2B companies looking for a middle ground in attribution, the practice of crediting marketing touchpoints for a conversion, can use a 40/40/20 split: 40% to the first interaction, 40% to the last, and 20% shared among those in between. This values discovery and conversion alike, although the weights are somewhat arbitrary. The `/performance-report` skill in Anthropic's marketing plugin names this the position-based, or U-shaped, model.